An agentic control plane that has observability and governance built in is what Snowflake offers as a Claude tracing partner. A unified AI control plane that pairs observability with evaluation is what Databricks offers. Teams already on either product can route OpenTelemetry traces there from the Claude API or the Anthropic SDK. Each trace is the complete record of a request, and both partners take it over the OpenTelemetry Protocol (OTLP).